**Q: I'm drafting a rotation runbook for a Claude Managed Agents app that uses GitHub. How many places can GitHub credentials be configured, and which Go call changes each?**

There can be two, set up independently of each other.

The first is the credential for GitHub's MCP server. It is stored in a vault, the Managed Agents container for MCP credentials, and the session points to that vault through `VaultIDs`. Rotate a vault credential with `client.Beta.Vaults.Credentials.Update`, which takes the credential ID and has `VaultID` in its params.

The second is the `AuthorizationToken` on the `OfGitHubRepository` entry in the session's `Resources`, which belongs to the mounted repository. Rotate it with `client.Beta.Sessions.Resources.Update`, which takes the resource ID and has `SessionID` in its params.

Give each its own runbook step. Both methods are in the Go SDK's beta namespace.